Claude Desktop on third-party (3P) 19.56994.0 widens which comments Claude can see on designs and decks made with Design and Slides. In that version or later, when Claude reads the comments on a design or a deck, it also sees the comments that the user didn't send to it with **Send to Claude** or `@claude`. Before that release, only the comment threads sent to Claude are visible to it.